Rowan, the financial assistant Rocket Money built on Claude, rests on a bet that Aaron Dignan, the company's VP of Product & AI, explained to Anthropic. In his view, technology over time brings to everyone what used to be exclusive to the 1%. The most successful people have a finance expert looking after things and advising them, and Rowan aims to put that in everyone's pocket. Dignan said it serves the many people who want to manage money well but lack the time, aptitude, or interest to sit in an app.